A junior analyst named Daniela has been handed a workbook with the structure already laid out: one tab for income, one for assets and liabilities, one for cash movements. The rows are labelled and the cells are empty. Her manager wants it filled in.

The matching tool is `3-statement-model`, a skill in the Model Builder plugin from the Claude marketplace. A 3-statement financial model consists of an Income Statement, a Balance Sheet and a Cash Flow Statement, which are the three tabs in Daniela's file. The skill's job is to complete, populate and fill out templates of that kind, and it is meant for requests to fill out model templates. Since Daniela has a template in hand and needs it populated, she adds Model Builder to Claude and asks for the template to be filled out.